**`url_not_allowed` in Claude Managed Agents**

`url_not_allowed` is the error result that `web_fetch` returns to the agent when a URL's host is not matched by `allowed_hosts`, the host list of a cloud environment with `limited` networking. This handling began on October 7, 2026. The other web tool reacts differently to the same list: `web_search` leaves out the results that come from unmatched hosts. If `allowed_hosts` contains no hosts, `web_fetch` returns no page and `web_search` returns no search result.